On her second week at a company that makes a workout-planning app on the Claude API, a developer opens the scored test set and finds it smaller and simpler than she expected. Her first draft of feedback gives the author a mark out of ten.

Anthropic's eval health checklist points the other way. The person who built an eval (the cases and scoring used to compare prompts or models) almost always has context that an outside auditor lacks: a constraint, a deadline or a deliberate trade-off. The small set may have been sized for a launch date she never heard about. An audit report exists to surface things worth a second look, not to grade the author's work.

She deletes the mark and rewrites each point as an observation, with openings such as "Something worth looking at is..." and "you might consider...".